**Right now I walk Claude's response twice in C#, once for reasoning and once for text. Is there something tidier?**

Yes, the `TryPick*` methods let you branch on block type inside a single `foreach`. Every item in `response.Content` from the Anthropic C# SDK is a `ContentBlock` union, and a `TryPick*` call narrows it to one variant, handing you the typed block through an `out` variable:

```csharp
foreach (var block in response.Content)
{
    if (block.TryPickThinking(out ThinkingBlock? t))
        Console.WriteLine($"[thinking] {t.Thinking}");
    else if (block.TryPickText(out TextBlock? text))
        Console.WriteLine(text.Text);
}
```

If `t.Thinking` prints empty on Fable 5/5.1/5.2, Mythos 5/5.1/5.2, Opus 4.7+ or Sonnet 5+, the display is at its omitted default. Request `new ThinkingConfigAdaptive { Display = Display.Summarized }` to get text.